An itinerary builder for hiking guides wraps every model call in one settings object, and its developer reuses that object for the backup model. The Claude API rejects the result with a 400: `fallbacks.{index}: '{field}' is not a supported field`.

The backup list is the `fallbacks` field of server-side fallback, a beta (header `server-side-fallback-2026-07-01`) that retries refused requests on another model. An entry can carry five fields only: `model`, `max_tokens`, `output_config`, `speed` and `thinking`. Anything else can be set only on the request, so it has to come out of the entry.

One more limit applies inside `thinking`. An entry can't use this value:

```json
"thinking": {"type": "between_tools"}
```

Doing so returns its own 400 error. The developer either moves `between_tools` to the top-level `thinking` of the request or gives the entry another thinking type.